**Q: I've got a long conversation going in the Python Claude Agent SDK, and I'd love to try two different approaches from exactly this point. Do I have to rebuild the conversation from scratch for each one?**

No, session forking handles this. Claude Agent SDK for Python 0.1.0 added the `fork_session` option, which you use when resuming a session. Resuming with `fork_session` branches the conversation, so different approaches can be explored from the same starting point. For your case, resume the session with `fork_session` once for each approach you want to try. The option is available from version 0.1.0, the release in which the Claude Code SDK became the Claude Agent SDK.